How many tokens will an existing prompt take on Claude Fable 5? Counts recorded on a model older than Claude Opus 4.7 don't answer that, because Claude Fable 5 uses the newer tokenizer that arrived with Claude Opus 4.7, and the approximate 30% increase varies with content and workload shape. When the model launched on June 9, 2026, the advice was to measure real prompts by sending them to the token counting API with `model: "claude-fable-5"`.